Knitting patterns in a craft app are long text files, and the developer returns them to Claude exactly as stored. That served while knitters only asked questions. Now they want "add a decrease row after the ribbing" and "look again at the sleeve section".

Claude's text editor tool (`str_replace_based_edit_tool`, offered through the Messages API) does not require line numbers in the result of a `view` command, so bare text is acceptable. Numbers become essential for two parameters: `view_range`, which examines a specific section of a file, and `insert_line`, which tells the `insert` command where to add content. Since the app builds the `tool_result` content itself, it can prepend them in Python, counting from 1:

```python
numbered = "\n".join(
    f"{n}: {line}" for n, line in enumerate(text.splitlines(), start=1)
)
```

Each line then reads like `1: Cast on 80 stitches.`